# How to run a Claude Code self-hosted runner with Docker Compose

Self-hosted environments, in public beta on Team and Enterprise plans, run Claude Code cloud sessions on runners that you deploy inside your own network. Docker Compose is a way to evaluate one.

Put the environment secret in a file named `environment-secret` beside your Compose file, then define the service:

```yaml
services:
  claude-runner:
    image: <your-registry>/claude-runner:latest
    command:
      - self-hosted-runner
      - --environment-secret-file
      - /run/secrets/environment-secret
      - --capacity
      - "4"
      - --base-dir
      - /workspace
    secrets:
      - environment-secret
    restart: always
    stop_grace_period: 90s

secrets:
  environment-secret:
    file: ./environment-secret
```

Two lines deserve attention.

**`restart: always`** brings the runner back whenever it exits, whether it crashed or left normally after draining, which is its graceful shutdown. A runner that can't start won't spin in a tight loop, because Docker lengthens the pause before each restart of a container that keeps exiting, up to a ceiling.

**`stop_grace_period: 90s`** is the stop timeout, the time Docker waits after `SIGTERM` before it kills the runner. The Kubernetes equivalent is `terminationGracePeriodSeconds`. If you later move to Kubernetes, set it explicitly, since the default there is 30 seconds and the pod can be stopped before the runner finishes shutting down.

Keep this recipe for evaluation. A Docker restart policy restarts the same container with its writable layer intact, so the runner returns to a reused filesystem, while the recommended hardening calls for a fresh one. In production, recreate the container for each run, or use an orchestrator that does so.